When work can be divided among specialists, a lead agent in Claude Managed Agents is able to hand it to subagents that run in parallel. The subagents share one filesystem, while each keeps a model, a prompt, and tools of its own, and the entire flow is traceable in the Claude Console. Anthropic's name for this capability on the Claude Platform is multiagent orchestration.